Get RBAC Group, a beta organization endpoint of the Claude API for Claude Enterprise organizations only, can be called from a shell with curl:

```bash
curl https://api.anthropic.com/v1/organizations/rbac_groups/$RBAC_GROUP_ID \
    -H 'anthropic-version: 2026-10-21' \
    -H "Authorization: Bearer $ANTHROPIC_API_KEY"
```

The shell variable `RBAC_GROUP_ID` supplies the ID of the RBAC (role-based access control) Group, and `ANTHROPIC_API_KEY` supplies the API key, sent as a bearer token. The `anthropic-version` header shown is optional.